**Decision guide: what a Content Credential check tells you about a code execution file**

On the Claude API, supported media generated with Claude's code execution tool and downloaded through the Files API has a C2PA Content Credential, a cryptographically signed manifest in its metadata. Inspect it with c2patool, an open-source command-line utility, or another C2PA-compatible tool, then interpret the outcome.

| Situation | Interpretation |
| --- | --- |
| The file is PNG, JPEG, GIF, WebP, TIFF, HEIC, AVIF, SVG, MP4, MOV, MP3, WAV, FLAC, or M4A, freshly downloaded | These are among the supported formats, so expect a credential. |
| The file is a PDF, text file, or office document | No signature is expected, since these formats aren't supported for signing. |
| You uploaded the file yourself | It was stored as-is, along with whatever credentials it had beforehand. |
| The file was re-encoded, converted, screenshotted, or stripped of metadata | Those steps remove the credential. |
| The download is a few kilobytes larger than the container copy, with another checksum | The added manifest accounts for it, and the visible content is the same. |

**If a credential is found,** it shows Anthropic as issuer, a timestamp, and the action description "Claude provided this file at the request of a user and may have created or modified the file contents." It can't identify which organization or request was involved, because nothing about you, your organization, or your request is recorded.

**If none is found,** don't conclude that Claude was uninvolved. The format may be unsupported, or later processing may have removed the manifest.